An embedded-firmware team has a Python script that sends coding tasks to `claude-sonnet-5`. They want Sonnet to keep writing the code while a Claude Opus model steers, and their first draft simply swapped the model name, which made Opus do everything.

The advisor tool (beta) separates the roles in one Messages API request. The top-level `model` is the executor, which generates the answer. The `model` inside the tool definition is the advisor, which the executor consults for guidance.

```python
client = anthropic.Anthropic()

response = client.beta.messages.create(
    model="claude-sonnet-5",
    max_tokens=16000,
    betas=["advisor-tool-2026-03-01"],
    tools=[
        {
            "type": "advisor_20260301",
            "name": "advisor",
            "model": "claude-opus-5-6",
        }
    ],
    messages=[
        {"role": "user", "content": "Design a ring buffer for sensor readings in C."}
    ],
)
```

The two models must form a valid pair. With `claude-opus-5-6` advising, the advice is encrypted: the executor can read it, and the script can't.